While cleaning up a newsroom's archive tool, Tobias finds a helper that looks up a file stored with the Claude API and passes the result around under the vague name `fileStuff`. He wants his code comments and variable names to match the name that the API uses for this result.

The helper calls Get File Metadata, the Claude API's beta files endpoint at `GET /v1/files/{file_id}`, where `file_id` is the ID of the File. What this endpoint returns is a `BetaFileMetadata` object, a record describing the file. In a sample 200 response, the JSON object carries `"type": "file"` along with fields such as `id`, `filename`, `mime_type` and `size_bytes`.

Tobias renames his wrapper after `BetaFileMetadata` and notes in a comment that it holds the response of `GET /v1/files/{file_id}`.